`cache_control` breakpoints, the markers that determine which sections of a Claude prompt can be cached independently, add no cost, and using more of them does not raise the bill. Claude prompt caching charges for content. Cache writes of new content cost 25 percent more than base input tokens with the 5-minute TTL (lifetime). Cache reads cost much less than uncached input, with a price that varies by model. Anything left uncached is billed as regular input tokens.